Four onchain questions map to four tools that Claude can call. Live gas-oracle prices come from `get_gas_oracle`. The block matching a given timestamp comes from `get_block_by_timestamp`. Event logs filtered by address and topics across a range of blocks come from `get_logs`, and the full list of supported chains comes from `get_supported_chains`. Claude gets all of them from the Etherscan connector in the Claude marketplace.